**Q: I'm curious how we'd tell who ran a given Cowork or Claude Code session, and when it happened. Does the record from Claude's Compliance API include that kind of thing?**

It does, in the part of the record Anthropic calls session metadata. For each Claude Cowork or Claude Code session, the metadata contains the verified user ID and email address, the organization ID, session IDs and per-message IDs, and timestamps. So the user ID and email address identify the person, and the timestamps give the timing. Metadata is one of two kinds of data in a Compliance API session record. The other is session content, which includes prompts and responses, tool calls content (web and MCP), and skills and artifacts content captured as transcript text.